**How does the ip-legal takedown skill handle case citations? My worry is that it quietly fills gaps from memory when our research tool finds little.**

The takedown skill in Anthropic's claude-for-legal ip-legal plugin forbids that. Any case or statutory citation, for example in an internal memo around a DMCA notice, must be verified on a legal research tool and carry a tag showing where it came from: `[Westlaw]`, `[CourtListener]`, `[user provided]`, `[model knowledge — verify]` or `[web search — verify]`. Citations whose tag includes `verify` get checked first. If a configured research tool comes up thin, the skill instructs Claude to present options to you rather than silently supplementing the results from the web or from model knowledge.